Tokens, web searches, and running time are what the platform meters as list cost for a Claude Managed Agents session. A team that wants that total held to $5 per session enters "500", because the amount is in cents. When sessions are launched by a deployment, every one of them receives that same cap. The limit is platform-enforced, acts as a hard stop, and is available on any model with a list price. This dollar cap is the session budget.